**Q: How do I keep idle sessions from losing their workspace when sandboxes come back after a self-hosted Claude Managed Agents database restore?**

Set the workspace retention value to `0` before sandboxes start. The setting is `CMA_SANDBOX_WORKSPACE_KEEP` in `.env` on Docker Compose, or `dispatcher.retentionDays` in each sandbox values file on Kubernetes. Note your usual value first, if you set one, so that you can put it back later.

```
CMA_SANDBOX_WORKSPACE_KEEP=0
```

Make the change in the files of the release you're starting, adding the line if it's missing. Without it, idle sessions can lose `/workspace` at the start.

A variable exported in a terminal overrides `.env`. In that case, note the exported value and unset it in the terminal where you started the servers.